AI experience and goals is the third area of the self-reflection exercise in Claude Academy's AI Fluency for Students course. It covers the experience a student already has with AI tools and any concerns about using AI in their studies. It also asks what the student hopes AI can help them achieve academically and what boundaries they want to set for AI use in their learning.